**Q: What can I reference inside a `condition` on an Anthropic federation rule? I want to allow our org's repos, but only from two branches.**

In Workload Identity Federation, `condition` is a string holding a Common Expression Language (CEL) expression, and it must evaluate to `true` for the incoming JWT to pass. Exactly one variable is available: `claims`. It is a map of the complete decoded JWT claim set, with nested objects exposed as nested maps.

This expression covers your case:

```text
claims.sub.startsWith("repo:acme-corp/") && claims.ref in ["refs/heads/main", "refs/heads/release"]
```

The first half requires `sub` to start with `repo:acme-corp/`. The second requires `ref` to be either the main or the release branch. Substitute your own organization and branch names.